UpdateSession (`POST /v1/sessions/{session_id}`) can move an existing `budget` cap in either direction on a Claude Managed Agents (beta) session, subject to one floor: the new value must exceed the list cost the session has already consumed. A value equal to that cost, or below it, is not allowed. Amounts are in cents, so "500" means $5. For a session that has consumed $2 of list cost, "250" and "900" are both valid new caps, while "200" and "150" are not. The call cannot add a budget to a session that has none.